**`iam/hashicorp-vault-policy.hcl` and its AWS counterpart**

`hashicorp-vault-policy.hcl` is the policy template that gives a self-hosted Claude Managed Agents server access to HashiCorp Vault. It lives in the archive's `iam/` directory next to `aws-secrets-manager-policy.json`, which plays the same part for AWS Secrets Manager. Both are used in two steps: replace the placeholders, then attach the policy to the identity that the server runs as. The Google Cloud Secret Manager file, `gcp-secret-manager-role.yaml`, works differently, because its comments contain commands for you to run.